**I've just inherited our Claude Desktop rollout and want to tighten things up a bit. Can I turn off the mode that bypasses permissions, and also keep it from reading files outside the folders people are working in?**

Both controls exist as boolean managed configuration keys, added in Claude Desktop v1.46388.1 (2026-09-04). `disableBypassPermissionsMode` disables bypass permissions mode, and `blockReadsOutsideWorkingDirectories` blocks reads outside working directories. Use those names directly for MDM (device management) deployment by plist or registry. For a local JSON file or bootstrap remote configuration, the names stay the same and are nested under `workspace`:

```json
{
  "workspace": {
    "disableBypassPermissionsMode": true,
    "blockReadsOutsideWorkingDirectories": true
  }
}
```